Two log files sit on Hannah's screen. She supports a law office's Windows meeting tool built on Zoom, and one machine logged "Result: 0" after login while another logged "Result: 1". She needs to know which one is healthy.

These numbers are `AuthResult` codes, which the Zoom Windows SDK passes to the `onAuthenticationReturn` callback. The authentication guide in the Zoom plugin, found in Anthropic's knowledge-work-plugins repository, includes a table of them. Code 0 is `AUTHRET_SUCCESS`: authentication worked, and the app should continue to join the meeting. Code 1 is `AUTHRET_KEYORSECRETEMPTY`, meaning the SDK Key/Secret is empty, and the listed solution is to check the JWT (JSON Web Token) that the app supplied.

So the first machine authenticated successfully and can move on to the meeting. On the second, Hannah should look at the token being passed in.